**If I leave a Claude Code project sitting untouched for a week, is it burning through my plan the whole time?**

No, simply existing costs no usage. A project (public beta) is one ongoing conversation where Claude coordinates tasks as threads, and an idle one uses your plan only when something wakes it. Examples of what can wake it include:

* a scheduled task in the project
* a pull request that a thread is watching, when CI fails or a review comment arrives
* a thread waiting on a usage limit, which by default continues on its own when the limit resets

So an untouched project can still show usage if one of these fires while you're away.